Sometimes a tool call in Claude Managed Agents is pending because your side owes it something: your application has yet to confirm it or return its result, or, in a self-hosted sandbox, your worker has yet to do so. In the vocabulary of the async tools beta, such a call "waits on you". Your client must answer it once its event arrives.